**Q: Do I have to send a version header when I add someone to a Workspace with the Claude API, and what does it look like?**

The Create Workspace Member endpoint of the Claude API lists `anthropic-version` as an optional header whose value is a string. The endpoint is `POST /v1/organizations/workspaces/{workspace_id}/members`, and it adds a user to a Workspace. Anthropic's curl example for it includes the header with the value `2026-10-21`:

```bash
-H 'anthropic-version: 2026-10-21'
```

That example sends it alongside two other headers, `Content-Type: application/json` and `Authorization: Bearer $ANTHROPIC_API_KEY`, and a JSON body with `user_id` and `workspace_role`.